Ingrid, a freelance translator, took over from Claude to get into an invoicing site using the "continue with Google" button. She downloaded nothing, checked one figure, and clicked the site's sign-out link, thinking that closed everything.

One step was missing. In Claude's cloud browser (a browser running on Anthropic's servers, in beta and rolling out gradually on Pro, Max, and Ultra plans), Claude stays signed in to sites in that chat or task and can act as the user. To prevent that, the user signs out of two things before handing the browser back: the site itself, and any account used to sign in to it, such as Google or Apple. Ingrid therefore signs out of the invoicing site and of Google, and only then selects "Hand back to Claude." If control has already returned to Claude, she takes control again and signs out.